**`claude_for_intune_browser_sso_enabled` (setting update type)**

`claude_for_intune_browser_sso_enabled` is the type of an entry in the `updates` array of a `parent_organization_settings_updated` activity in Anthropic's Compliance API (`GET /v1/compliance/activities`). It records a change to the parent organization setting that turns on browser single sign-on (SSO) for Claude for Intune for all of the parent's organizations. Its `current_value` and `previous_value` are optional, and each is a boolean or null. This example shows the setting being turned on:

```json
{
  "type": "claude_for_intune_browser_sso_enabled",
  "current_value": true,
  "previous_value": false
}
```